**Delete bundle (Claude Tag)**

**Delete bundle** is the menu choice on a bundle's page in the settings for Claude Tag, Claude's Slack app. A bundle holds credentials, and deleting it removes those credentials everywhere the bundle applied. Memory, routines, and session transcripts stay. Running sessions may keep a revoked credential for a short window before the change propagates. If the bundle was a channel rule's only bundle, the rule's environment goes too. An Owner or a Claude Tag admin can delete a bundle, but only an Owner can delete one that a channel rule names.